A code reviewer notices that a colleague's Zoom bot starts recording without first asking whether it is allowed to. She wants a pattern that checks before each attempt and moves on if it fails.

The `startRecordingWithFallback` example in the Zoom plugin's Meeting SDK bot guide pairs every start call on the `IMeetingRecordingController` with a check that must return `SDKERR_SUCCESS`. The pairs are `CanStartRawRecording()` then `StartRawRecording()`, `CanStartRecording(true)` then `StartRecording()`, and `CanStartCloudRecording()` then `StartCloudRecording()`. The local step passes a timestamp and a file path:

```cpp
if (ctrl->CanStartRecording(true) == SDKERR_SUCCESS) {
    SDKError err = ctrl->StartRecording(
        chrono::system_clock::now(),
        "/tmp/bot_recording.mp4"
    );
    if (err == SDKERR_SUCCESS) {
        cout << "[RECORDING] Using local recording" << endl;
        return;
    }
}
```

The result of each start call is also compared with `SDKERR_SUCCESS`, so a failure at either point passes control to the next method.